Before writing the first request of a Claude spending dashboard, a developer has to pick between two reporting interfaces. One is legacy, with the endpoints `/v1/organizations/usage_report/messages` and `/v1/organizations/cost_report`, and is called the Usage and Cost API. The other offers a wider set of dimensions for filtering and grouping results and currently carries beta status. New work should go to this second one, the Usage and Cost Analytics API, and existing code on the legacy endpoints can be moved over to it.